**How an agent handles `policy_denied` under the openshell-policy-advisor skill**

The `openshell-policy-advisor` skill, part of NVIDIA OpenShell's policy advisor guide, gives an agent a fixed order of steps for a request that fails with `policy_denied` in an OpenShell sandbox. The skill says that such a denial should not be treated as final if the user's task still needs the request. The steps below apply when that condition holds.

1. **Read the guide.** The agent starts with the file `/etc/openshell/skills/policy_advisor.md`.
2. **Look at the policy in force.** It inspects `http://policy.local/v1/policy/current`, which shows the current policy.
3. **Propose a change.** It submits a proposal to `http://policy.local/v1/proposals`. The skill asks for "the narrowest proposal".
4. **Wait.** The agent waits on `/v1/proposals/{chunk_id}/wait?timeout=300`. In this path `{chunk_id}` is a placeholder, and the query string sets `timeout` to 300.
5. **Retry on one condition.** The denied request is sent again only after approval with `policy_reloaded: true`.

The locations involved, in the order that the agent uses them:

```
/etc/openshell/skills/policy_advisor.md
http://policy.local/v1/policy/current
http://policy.local/v1/proposals
/v1/proposals/{chunk_id}/wait?timeout=300
```

The two steps that gather information come first, so the agent has seen both the guide and the current policy by the time it writes a proposal. Submitting the proposal does not permit a retry. The skill places the wait between the submission and the second attempt, and it ties that attempt to an approval that comes with `policy_reloaded: true`.